The tool search tool on Claude Platform, which lets Claude discover and load tool definitions on demand, is available on Claude 4.5 and later models. That compatibility applies equally to its two variants: Regex (`tool_search_tool_regex_20251119`), where Claude searches with regex patterns, and BM25 (`tool_search_tool_bm25_20251119`), where Claude searches with natural language queries. Supported model IDs include `claude-opus-5-6`, `claude-sonnet-5-6`, `claude-haiku-4-5-20251001` and `claude-opus-4-5-20251101`.